Circleback's customers reported saving hours daily and redirecting that time to higher-impact work, according to Anthropic's case study on the Claude-powered meeting intelligence platform. Co-founder Kevin Jacyna summarized the benefit: “We’re giving customers time back for high-leverage tasks, giving them peace of mind knowing that details from calls can be easily found and referenced.”